A quality analyst at a travel agency's call center reports that one customer conversation looks wrong in the dashboard. The developer who picks up the report needs a way to find that exact conversation in the underlying data and isn't sure which values to request.

The phone reference of the Zoom plugin, a partner-built Claude plugin in the anthropics/knowledge-work-plugins repository, includes correlation IDs among the questions to ask first when troubleshooting a Zoom Phone integration. These are the identifiers used to connect records of a call. It names four: `call_id`, `call_history_uuid`, `call_element_id` and the recording ID. The question is which of them are available. The same reference warns against relying on a single identifier across all endpoints, so the developer should ask the analyst for every one of the four that she has.